**High-signal results from custom tools**

High-signal information is all that a custom tool's response should contain in Claude Managed Agents (beta). Two guidelines follow. Return identifiers that are semantic and stable, such as slugs or UUIDs, rather than opaque internal references. Include only the fields Claude needs to determine its next step. A bloated response wastes context and makes it harder for Claude to extract what matters.